**Why the provider and models survive Claude Code managed settings**

A device can carry Claude Code's own managed settings, which by default cause Claude Code to ignore the managed policy from Claude Desktop on third-party (3P). The inference provider and models configured in Claude Desktop still take effect in Code sessions, the app's embedded Claude Code interface. They travel a separate path, straight from Claude Desktop to the Claude Code process. Keys on this path are called "Always applied" keys, and exceptions exist for some of them.